# Glossary: mid-conversation tool changes in the Claude Messages API

**Cached prefix.** The unchanged opening portion of a request that prompt caching reuses. It begins with `tools`; the top-level `system` field precedes every message.

**Invalidation.** Loss of cached content after an edit. A modified `tools` array costs the cache for the entire conversation, and a modified `system` field costs it for all content that comes later.

**Mid-conversation system message.** A `role: "system"` message appended to `messages`. Its status is stable.

**Mid-conversation tool change.** A beta feature for altering the tools on offer between turns while the prefix survives. The complete set sits in a fixed `tools` array, and blocks inside a system message turn tools on or off.

**Beta header.** What enables tool changes: `inline-tools-2026-09-15` or `mid-conversation-tool-changes-2026-07-01`, depending on the platform.

**`tool_addition`.** The block that offers a tool.

**`tool_removal`.** The block that withdraws a tool.

**`tool_reference`.** The value of a block's `tool` field that points at something declared in `tools`, written `{"type": "tool_reference", "name": "..."}`.

**`tool_reference_unresolved`.** The `error.details.error_code` that the Claude API attaches to the 400 error returned when a reference names a tool absent from `tools`.

**Supported models.** System messages and tool changes share one list:

| Family | Model IDs |
| --- | --- |
| Opus | `claude-opus-4-8`, `claude-opus-5`, `claude-opus-5-5`, `claude-opus-5-6` |
| Sonnet | `claude-sonnet-5-5`, `claude-sonnet-5-6` |
| Haiku | `claude-haiku-5-5` |
| Fable | `claude-fable-5`, `claude-fable-5-1`, `claude-fable-5-2` |
| Mythos | `claude-mythos-5`, `claude-mythos-5-1`, `claude-mythos-5-2` |